**Can't find `ErrorCode` at the root of the `anthropic` Rust crate, though `CallError` is there. Where is it, and anything to know before I write the `match`?**

`ErrorCode` is in `anthropic::error`. The crate's root holds the error types themselves: `CallError`, which a failed Claude API call returns, and `StreamError`, which a stream returns when it fails after it has started.

```rust
use anthropic::{CallError, StreamError};
use anthropic::error::ErrorCode;
```

Streaming code therefore meets both types, depending on when the failure happens. As for the `match`, the first arm that matches wins, so narrower patterns belong at the top. A bare `CallError::Api(error)` arm matches every error response. Placed first, it takes the errors meant for a guarded arm such as `CallError::Api(error) if error.is_server_error()`.